Twenty screen captures in one conversation amount to about 20,000 to 36,000 input tokens, given that a single capture costs approximately 1,000–1,800. Tokens are only part of the concern: image count and request size are both capped by the Claude API. Any session in which Claude controls a desktop for many turns moves steadily toward those caps. The remedy for a computer use integration is to reduce the accumulated screenshot history while the conversation is still under them.